**Q: I use artifact templates on claude.ai. I thought those were browser-only, but a coworker says she uses them from Claude Code. Who's right?**

Your coworker is. The artifact templates on your claude.ai account also work from Claude Code. Pick the Claude Design template for a visual design, or the Claude Docs template for a document that other people will read and edit. An account can include further templates, such as Sheets, Whiteboards, or Data. To see which ones your session has, ask Claude to list the artifact templates available to you. Artifacts must be available in the session, and on Team and Enterprise plans the template has to be turned on for your organization.